**Q: Is Claude's voice mode English-only?**

No. On every plan, in Claude Mobile, Claude Desktop and on the web, voice mode handles the languages below. All except English are in beta.

Amharic, Arabic, Belarusian, Bosnian, Bulgarian, Cantonese, Catalan, Chinese (Mandarin), Croatian, Czech, Danish, Dutch, Egyptian Arabic, English, Estonian, Finnish, French, German, Greek, Hebrew, Hindi, Hungarian, Indonesian, Italian, Japanese, Kannada, Korean, Latvian, Macedonian, Malay, Marathi, Norwegian, Persian, Polish, Portuguese, Romanian, Russian, Serbian, Slovak, Slovenian, Spanish, Swahili, Swedish, Tagalog, Tamil, Telugu, Thai, Turkish, Ukrainian, and Urdu.